While sketching the data model for a real-estate listing writer, a developer draws one box labeled "Claude account" and can't decide who owns it. Her company pays Anthropic today, yet she wants brokerages to pay for their own usage.

In Claude Platform OAuth, which is in beta, the term she needs is Claude organization: an organization account with Anthropic. Her diagram needs several such boxes. Her company has a Claude organization, and every brokerage that links its organization for billing has one too.

The distinction tells her where each record belongs. Her OAuth app, the registration that identifies her product to `auth.claude.com`, sits in her company's organization. So do her user profiles, the records that stand for her customers. A brokerage's own Claude organization is the other end of the link, and a connection, whose ID starts with `ocon_`, ties it to one of her user profiles.